**One question, one printed answer**

Grace teaches an evening programming class. She wants to show students that Claude really uses her dice-rolling tool, with a single command and no chat session to open and close.

Her tool lives on an MCP server, a program that gives Claude tools it can call, and she registered it with Claude Code under the name `quickstart`. `claude -p` fits her demo because it runs a single prompt without opening an interactive session and prints the answer. It needs a signed-in account to send the prompt. With the server running, she types this in the folder where she registered it:

```bash
claude -p "Roll three 20-sided dice using the quickstart server and tell me each roll and the total." \
  --allowedTools "mcp__quickstart__roll_dice"
```

The `--allowedTools` flag lets Claude call that tool without stopping to ask. Claude calls her server and reports each roll and the total.